**Federated credential errors that Claude reports in a Claude Tag thread**

A federated credential error in Claude Tag occurs when a request can't be sent with a credential connected through Federated agent access. It consists of an HTTP status and a one-line reason, which Claude usually quotes in the thread. With HTTP 403 and 502, the reason can name the connection in parentheses, as in `("gateway.example.com")`. There are exceptions, such as a channel where Claude has channel-only access. Neither of the two 503 reasons names the connection.